**How to Set Up a First Agent on Claude Managed Agents**

Anthropic offers two entry points to Claude Managed Agents, its service that runs agents on managed infrastructure: the Claude Developer Console and Claude Code.

**Know what you are defining.** The service has three primary resources. The agent is a configuration of a model, a prompt, tools, and guardrails. The environment is where it executes: a sandbox container with its networking rules and pre-installed packages, hosted either on Anthropic's cloud or on infrastructure you control. A session is a single run.

**Route 1: the Console.**

1. Go to the Claude Developer Console at platform.claude.com and open the quickstart.
2. Pick an agent template, or describe the agent you want in plain language.
3. Continue through the steps until the agent is created, the environment is configured, and a session is live. The Console streams the run as it happens.

Anthropic says the quickstart yields a production-ready agent that you can secure and deploy in minutes.

**Route 2: Claude Code.** The `/claude-api` skill is included by default. It supplies Claude with detailed, up-to-date reference material for building applications on Managed Agents, and Anthropic highly recommends using it for setup best practices. To create a new Managed Agent from scratch through an interview-driven walkthrough, run:

```
/claude-api managed-agents-onboard
```

**Inspect the result.** The Console provides a native visual timeline of your agent sessions and a debugging experience for examining any transcript in depth. Every event is recorded, so you can scrub along the timeline, open a step, and read its raw payload.